**When an Analytics API query is too big or has the wrong path**

A URL over 8 KiB, or one with more than 256 query parameters, is rejected by the beta Claude for Government Analytics API with status 414, so split the values over several requests. Shortening the time range is the remedy for a 400 coded `query_too_large`. Either shortening the range or using fewer `group_by[]` fields addresses a 504 coded `query_timeout`. Requests must also use a path ending in `/usage` (token usage) or `/cost` (estimated cost), which is the correction for the 404 message `no such Analytics API endpoint`.